**Telling users what to type after a skill's name, and using it by name**

When a Claude Code skill takes input, there are two separate needs. Users benefit from a reminder during autocomplete, like `[issue-number]`, and the frontmatter field that supplies it is `argument-hint`. The skill's instructions in `SKILL.md` benefit from readable placeholders of the `$name` form, and those come from the `arguments` field. Its first name goes with the first position, its second name with the second position, and so on. Either a YAML list or a string with spaces between the names works.

```yaml
---
argument-hint: "[issue] [branch]"
arguments:
  - issue
  - branch
---

Fix issue $issue on branch $branch.
```